**Pruning orphaned resources with `ant apply --prune`**

The `--prune` option belongs to `ant apply`, the `ant` CLI command (version 1.30.0 or later) that syncs Claude API resources with files in a repository. It acts on managed resources whose defining files no longer exist. Skills are deleted outright, and every other kind, such as agents, environments and deployments, is archived. Omit the option and nothing is removed: the missing file produces a warning while the resource remains on the API.

```bash
ant apply --prune
```